**Q: We have both Wealthbox and Redtail connected. As I understand it, the pre-meeting skill asks me which one to trust instead of reading both. Correct?**

Correct. When two connected tools could supply the same data, such as two CRMs or two portfolio platforms, the `pre-meeting` skill in Anthropic's Claude for Financial Advisors plugin follows the Ask-Once, Then Route Convention in a fixed order. Claude identifies the household in one system, then asks you once which system is the book of record, meaning the one to treat as authoritative. A single question covers every overlap. The overlapping read then goes to the system you named and only that one. Reads that don't overlap with anything go out as usual.